The "Action Required" list in the draft announcement `drafts/announcement-sse-deprecation.md`, from the GitHub repository anthropics/claude-ai-mcp, has one item for each kind of MCP (Model Context Protocol) server. New servers are told: "Use Streamable HTTP transport". Existing SSE (Server-Sent Events) servers are told: "Consider migrating to Streamable HTTP". The announcement concerns Claude.ai's MCP integration, and its status is "Draft - needs comms review".